`max_jwt_lifetime_seconds` caps the spread between the `iat` (issued at) and `exp` (expiry) claims of assertions from a Claude API federation issuer (beta). Allowed values run from 1 to 176400 seconds, which is up to 49 hours, and the default is 3600 seconds, or 1 hour. Assertions must carry both claims, and one with a missing `iat` is rejected.

```json
{
  "issuer_url": "https://token.actions.githubusercontent.com",
  "name": "github-actions",
  "max_jwt_lifetime_seconds": 7200
}
```